# Decision guide: ask Claude for a moderation verdict, or compile the policy?

A team that wants Claude to enforce a written content policy has two broad designs to choose from.

**Option A: prompt-based verdicts.** Paste the policy into a prompt, add the content, and ask for a decision. This is the obvious build, and it works in a demo.

**Option B: compiled rules.** Use the pipeline from the Claude Cookbook guide "Content policy enforcement with Claude". Claude is called in only two stages: a compiler that converts policy clauses into JSON rules, and an extractor that converts content into typed fields. The verdict comes from a rule engine that contains no model.

Three questions separate the options at production volume.

| Question | Prompt-based verdicts | What production needs |
|---|---|---|
| Is the decision repeatable? | One item can receive different verdicts on different runs | Identical inputs lead to identical decisions |
| Can a rejection be explained? | The explanation is whatever prose the model generated | An evidence trail of rule, assertion, and expected vs. actual value |
| Can a policy change be reviewed? | It is an unreviewable prompt edit | Versioned, diffable rule artifacts that can be replayed |

Option B is built around the right-hand column. The engine applies compiled rules to extracted fields, so the same inputs give the same verdict. It also records an audit trail per assertion, where an assertion is a single check on a field inside a rule.

Choose Option A only when a demonstration is the goal. Choose Option B when moderation runs at production volume and decisions have to be consistent and traceable. In Option B Claude still reads policy like a policy person and content like a reviewer, but it never issues the verdict.